`use_foundry: "true"` is the input that runs the Claude Security plugin's GitHub Action, a vulnerability scanner, on Microsoft Foundry. The workflow also adds `id-token: write` to `permissions`, signs in through `azure/login@v2`, names the Foundry resource in `foundry_resource`, and gives the Sonnet and Opus model names.

```yaml
      - uses: azure/login@v2
        if: github.event.pull_request.head.repo.full_name == github.repository || !github.event.pull_request
        with:
          client-id: ${{ vars.AZURE_CLIENT_ID }}
          tenant-id: ${{ vars.AZURE_TENANT_ID }}
          allow-no-subscriptions: true

      - id: claude-security
        uses: anthropics/claude-plugins-official/plugins/claude-security
        with:
          use_foundry: "true"
          foundry_resource: your-resource-name
          default_sonnet_model: claude-sonnet-5
          default_opus_model: claude-opus-4-8
```